**Same condition operator for both IDs?**

*I've written plenty of KMS policies. For the Anthropic workspace restriction I put the org ID and the compartment IDs together under StringEquals. Is that the intended form?*

No, the two IDs use different operators. In the workspace-limited AWS KMS policy for an Anthropic customer-managed encryption key (CMEK), the organization ID is matched with `StringEquals` on `kms:EncryptionContext:anthropic:org_uuid`. The compartment IDs, which identify Claude workspaces, are matched with `StringEqualsIfExists` on `kms:EncryptionContext:anthropic:compartment_uuid`. Each value is written as an array:

```json
"Condition": {
  "StringEquals": {
    "kms:EncryptionContext:anthropic:org_uuid": ["<ORGANIZATION_UUID>"]
  },
  "StringEqualsIfExists": {
    "kms:EncryptionContext:anthropic:compartment_uuid": ["<COMPARTMENT_UUID>"]
  }
}
```

Move your compartment key into its own `StringEqualsIfExists` block within the `AllowAnthropicCMEKCrypto` statement.